`ubuntu-24.04-firewall` is a GitHub-hosted runner that filters a job's outbound network traffic. In the anthropics/claude-agent-sdk-python repository it provides the egress-firewall protection, the first of three protections for GitHub Actions jobs that call Claude. The repository's CLAUDE.md says not to move a job that calls Claude to another runner. A job selects it with this line:

```yaml
runs-on: ubuntu-24.04-firewall
```